Offboarding a finished client at an advertising studio involves a script that deletes the client's leftovers through Claude Platform's Compliance API. One delete comes back as 409 Conflict, and the developer's patch is to sleep thirty seconds and try once more. The delay changes nothing. A 409 from the Compliance API means that the request conflicts with the resource's current state, so the state has to change before another attempt is useful. A typical example is a resource with child resources still attached, which must be detached first. The script should treat 409 as a stop: read `error.message`, resolve the conflict, such as by detaching the children, and only then retry the original request. Backoff loops suit transient errors like 502 or 503, not this status.